# Glossary: units that appear in Claude Platform billing

**MTok.** One million tokens, the unit for each model's input, output and cache prices in USD. The cache read price varies by model.

**Search.** The metered unit of the web search tool, priced at $10 USD per 1,000 on the Claude API. Result count has no effect on it: every search is a single use, and one that ends in an error carries no charge. Responses report searches in `usage.server_tool_use.web_search_requests`. Tokens for the search results are billed separately at standard rates.

**Fetch.** One use of the web fetch tool. Unlike a search, it has no price of its own, and only the tokens of the fetched content in the conversation context are billed.

**Session-hour.** The unit of session runtime in Claude Managed Agents. Runtime is one of the two things that Managed Agents is billed on, and tokens are the other.

**Claude Consumption Unit.** A billing unit used by two cloud offerings. On Claude Platform on AWS, the token and runtime charges of a Managed Agents session convert to Claude Consumption Units at the standard rate. Claude Models on Google Cloud (Anthropic managed) bills usage in the same unit.

## Cases that need a different source of prices

**Managed Agents on Amazon Bedrock.** The usage is billed by AWS, and Anthropic's published Managed Agents rates are not the ones charged.

**Self-hosted Claude Managed Agents.** Pricing is obtained by contacting your Anthropic account team.